An engineering manager is asked by one of her developers for approval to submit a set of code examples to an outside project during work hours. Her one question is under what terms the submitted work will be licensed. The project is the Zoom Developer Platform Agent Skills, the skills in the partner-built Zoom plugin in the GitHub repository anthropics/knowledge-work-plugins. Its contributing guide answers in one sentence: "By contributing, you agree that your contributions will be licensed under the MIT License." The agreement is tied to the act of contributing. She tells the developer that the examples will be MIT-licensed once contributed, and she reminds him that the same guide also says not to copy proprietary code without permission.